Growth, profitability and per-share results can all be read from one statement when it carries rows for year-over-year revenue growth, gross margin, EBITDA margin, EBIT margin, tax rate and net margin, each as a percentage. Share counts are given twice, as `Basic shares (M)` and `Diluted shares (M)` in millions, and earnings per share twice, as `Basic EPS` and `Diluted EPS`. The statement laid out this way is the income statement template of Anthropic's initiating-coverage skill in the financial-services repository.